**Handling too many requests to Zoom**

Exponential backoff (waiting progressively longer between retries) and batching operations are the two measures that the partner-built Zoom plugin recommends when a script sends too many requests to the Zoom REST API. The advice comes from the plugin's guide to creating a Zoom user and then a meeting for that user. In the guide's table of common errors, the error that signals this condition is 429 Rate Limit.